A paralegal at a software company has been asked to write a reusable reply for people who send in questions about the privacy policy. He is unsure what the reply must contain beyond a polite greeting.

Anthropic's Legal Productivity Plugin, in the knowledge-work-plugins repository, answers this in its legal-response skill, which generates replies to common legal inquiries from templates. For privacy inquiries it names four key template elements. The template should reference the organization's privacy notice, give specific answers based on current practices, link to relevant privacy documentation, and provide contact information for the privacy team.

In his draft, then, the answer describes what the company does today, points the reader to the notice and supporting documents, and ends with a way to reach the privacy team. The skill assists with legal workflows without giving legal advice, so a qualified legal professional should review each reply before it goes out.